"How much can quality drop?" is the quality question in `/claude-api latency-optimize`, with two levels for a Claude application. "No drop", the default, tests every change that fits and keeps only those scoring at least as well as today on the project's eval, allowing for normal run-to-run noise. "Allow a quality drop" also keeps faster changes that score lower, as a smaller model or lower effort might. When the project has no eval, the question is skipped.